Once per agent loop and conversation is the limit on how often Claude Code attaches a given subdirectory `AGENTS.md` after a file is read, and that count resets when the context is recomputed following a compaction or `/clear`. Some files are never attached this way: those already among the context's instruction files, and those that a `CLAUDE.md` in the same directory claims or imports. A file the loop has already received is skipped as well. These conditions are enforced by the `tool.call` hook on `Read` in the agents-md mod.